**Q: Parsing clinical-note-extract output downstream. Which keys come from the worker and which get added later?**

Under the output contract of the clinical-note-extract skill in anthropics/healthcare, the extraction worker emits this for each field, holding only what it read:

```
{value, span, location, presence?, temporality?, experiencer?, null_reason?, unit?}
```

Keys marked `?` are optional. The validation step then attaches `span_verified`, which records whether the cited span appears verbatim in the note, along with whatever the field's `check` produced. A terminology check contributes `code`, `code_status` and `display`, for example, and a range check contributes `range_flag`.